**Q: What's the format for `fallbackModel` in Claude Code? One string? And can I override it for a single run?**

It's an array of model aliases or IDs, tried in order when your primary model is overloaded or unavailable. This example tries Sonnet 5 first and Haiku 5.5 second:

```json
{
  "fallbackModel": ["claude-sonnet-5", "claude-haiku-5-5"]
}
```

An entry of `"default"` expands to the default model. The key is unset by default and can go in user, project, local, or managed settings. For a single run, pass the `--fallback-model` flag, which takes precedence over the key for that one session.